An auction-tracking service for antique dealers has its connector listing sitting unpublished, and the listing lets dealers browse without logging in. The team hopes newcomers can register in one step as they add the connector in Claude.

That capability is sign-up from a connector, part of signing in with Claude (beta), and the listing has to meet several conditions at once. The connector must be remote. Its listing must be a Verified listing, since a Community listing doesn't qualify. The listing must be published, and it must have one server address. Finally, **Authentication requirement** on the listing must be set to **Always required**. For the auction service, two gaps are already visible: the listing needs publishing, and the authentication setting needs to change to **Always required**. The team then confirms the Verified status and the single server address.